**Security reviews are not showing up in Claude Code: where to look first**

A developer who has installed the security-guidance plugin in Claude Code may notice that no security reviews are appearing. The plugin has three layers: a pattern check on each edit, a diff review at the end of a turn, and a review on `git commit` and `git push`. Any of them can skip, and the two git-based reviews skip silently outside a repository. Troubleshooting starts with the plugin's runtime diagnostics, which it writes to this path:

```text
~/.claude/security/log.txt
```